Hundreds of times a week, a comics publisher's script asks Claude whether a new panel matches the hero's character reference sheet. The script reads the sheet from disk and re-encodes it as base64 for every request, although the sheet never changes.

The Files API replaces that routine with "upload once, reference many times." The developer uploads the reference sheet a single time, saves the `file_id` that comes back, and puts that identifier in later Messages API requests instead of base64 data:

```python
reference_sheet = {
    "type": "image",
    "source": {"type": "file", "file_id": saved_file_id},
}
```

This Python block goes in the `content` list of a `user` message like any other image. File sources suit images that are used repeatedly and cases where encoding overhead should be avoided. They are not an option on the base64-only platforms, Amazon Bedrock and Claude Models on Google Cloud (Google managed).